**Q: Our visitors aren't very technical. I've heard that with Zoom's cobrowsing they don't have to download an extension or anything before an agent can help. Is that true?**

It is true. Customers using the Zoom Cobrowse SDK don't need to install anything, according to the get-started guide in the Zoom plugin (anthropics/knowledge-work-plugins). The SDK is pure JavaScript delivered via CDN, and no plugins or extensions are needed. It is integrated into the website itself, so in the guide's example the customer opens the page, clicks "Start Support Session", and shares the displayed PIN with the support agent.